`track-read.sh` in anthropics/cwc-long-running-agents holds the patterns that define evidence: only a matching file, such as a screenshot, console log or result file, counts. A `PreToolUse` hook then denies any write to the results file unless the agent has first opened one of those files with the Read tool. The shipped hook is intentionally simple, and the comments in `verify-gate.sh` note the gaps that a production version would close.